**No error on `minLength`, so it's enforced, right?**

*My schema requires a summary of at least 50 characters. The request succeeded, so I dropped my validation.*

Put the validation back. The Claude API accepts `minLength` and `maxLength` in a structured outputs schema, but it doesn't enforce either one. A successful request tells you only that the keyword was tolerated, and the string you receive can still fall outside the range. This differs from numerical constraints such as `minimum`, which return a 400 error. With string lengths there is no error to alert you, so check them in your own code after parsing. JSON outputs and strict tool use share this limitation, and some rules differ on Claude 5.5 and earlier models.